**Subtotal: For Shoppers and the data it gives Claude**

Subtotal: For Shoppers is a plugin listed in the Claude marketplace. It connects Claude to a shopper's own purchase history, drawn from the retail accounts that the shopper links through Subtotal. Walmart, Target and Amazon are examples of the retailers it covers. The plugin also has a second purpose, which is to let the shopper control which brands receive their purchases.

Linking is how a retail account becomes available. Claude hands the user a secure Subtotal Link, and the user then signs in to the retailer personally. The plugin's listing states two limits on Claude's part in this arrangement: Claude never sees the retailer password, and it can't place orders.

Once an account is linked, the shopper can ask about purchases in plain English. A question might concern the amount spent at one retailer last month, the purchases that fall in a given category, or the items that made up a particular order.

Two rules narrow the history that appears in Subtotal: For Shoppers. The first applies to accounts that a brand linked under the user's email. Such an account shows only the purchases that the brand received. The second rule covers items marked sensitive, which are never included. A shopper reading an answer about past purchases should keep both rules in mind, since either one can leave purchases out of what is shown.